Destination emails are notifications that a Claude organization's admins can get about OpenTelemetry destinations, the OTLP endpoints that receive Claude API spans. They cover two kinds of event. Configuration events are someone adding a destination or changing where or what it sends. Health events are a destination's deliveries continuing to fail, or the API disabling the destination.